**`terraform plan -refresh-only` has to run before the apply (Anthropic Terraform provider)**

This command reveals a workspace in which someone enabled a federation rule outside Terraform. The extra workspace appears in the rule's `workspace_ids` attribute.

```bash
terraform plan -refresh-only
```

Timing matters. The next `terraform apply` writes the longer list into state, and from then on no plan displays the difference. A plain `terraform plan` doesn't help, because it reports no changes. Terraform also takes no corrective action, so the rule remains enabled in the workspace that your configuration never declared.